**Q: Under the claude-code-playground CLA, what counts as sending something in? And can I share an idea without it being treated as a contribution?**

The claude-code-playground Individual Contributor License Agreement v2.2 defines "submitted" broadly: any form of electronic, verbal or written communication sent to Anthropic, PBC or its representatives. That includes, but is not limited to, communication on electronic mailing lists, source code control systems and issue tracking systems managed by or on behalf of Anthropic, PBC for discussing and improving the Work, meaning the products that the company owns or manages. There is an opt-out. Communication that you conspicuously mark, or otherwise designate in writing, as "Not a Contribution" is excluded.